**Q: I'm new to the Claude Agent SDK. I assumed that the only way to get JSON out of an agent was to ask for it in the prompt and parse the text myself. Is there something better in Python?**

There is: `ClaudeAgentOptions` takes an `output_format` option that asks for a reply matching a JSON schema you supply. The Claude Cookbook's scheduled repository reviewer uses it for its verdict and findings:

```python
options = ClaudeAgentOptions(
    output_format={"type": "json_schema", "schema": schema},
)
```

Here `schema` is a Python dict holding the JSON schema. The reply arrives already validated against it, and the reviewer reads it from `structured_output` on the final `ResultMessage`. A `StructuredOutput` entry appears among the tools in its run summaries. That entry comes from `output_format` rather than `allowed_tools`, and it only carries the reply.